Delete Bundle Credential is the Claude Tag endpoint in Anthropic's beta organization API that deletes a credential from a Bundle, along with the access to hosts that the credential gave.

```
DELETE /v1/organizations/claude_tag/bundles/{bundle_id}/credentials/{credential_id}
```

Claude Tag stops sending the credential within about a minute. The deletion does not revoke the secret at the service, and it cannot be undone.